A gym chain's developer keeps a private spreadsheet of which region code each claude.ai project carries, and it has drifted from reality. Asking claude.ai directly would be more dependable.

The codes are project tags, and the Admin API can read them with nothing but the project ID. In the Python SDK:

```python
client = anthropic.Anthropic()

project_tags = client.beta.organization.apps.projects.tags.retrieve(
    "claude_proj_01KGp4eZNug9ri4kE35RSppq"
)

for key, value in project_tags.tags.items():
    print(f"{key}: {value}")
```

The result is the same `project_tags` object that an update returns. An untagged project comes back with `tags` equal to `{}`, so the loop prints nothing. The call is useful at two moments: before a change, to see what the project has, and afterward, to check the change. It needs an Enterprise Admin API key with the `read:project_tags` scope, and it is in beta for eligible Claude Enterprise organizations.